A genealogy research agent relies on four sorts of tools, and its developer can see only two of them in her monitoring view. Server tools and an archive reached through the MCP connector appear. The family-tree lookup run by the tool runner and the scripts in a self-hosted sandbox are missing.

With OpenTelemetry tracing for Claude, the place where a tool runs decides which kind of tracing records it:

| Tool | Recorded by |
| --- | --- |
| Server tools, run by the API | API tracing |
| MCP connector tools, run by the API | API tracing |
| Client tools, run by the tool runner | SDK tracing |
| Tools in a self-hosted sandbox | SDK tracing |

She has API tracing only. Adding SDK tracing, by registering a tracer provider with the Anthropic SDK, fills in the other two rows. All four kinds of tool need both kinds of tracing.